A navigation times out at the moment an earlier download finishes saving. The executor for the Claude API's browser use tool (`browser_toolset_20260801`) returns only error text for that navigation, with `is_error: true`, and holds the `download_completed` event back. As soon as a later call succeeds, that result's `browser_state` block carries the held entry. The deferral is required because error results must never include `state_changes`, the list in which download events are reported.